Keyword Research Skills - Automations.app is a plugin listed in the Claude marketplace. Its maker is Automations.app, and the listing files it under three categories: Marketing, APIs and Websites. The plugin carries the Verified developer tier, a label given to plugins that come from developers whose identity Anthropic has verified.